Some folders inside `~/.claude/`, the Claude Code directory in your home folder, are legacy leftovers that current versions do not write. Removing them during a manual cleanup costs you nothing at all. Four directories fall into this group, and you can recognize them by name: `image-cache/`, `logs/`, `statsig/`, and `todos/`.